A lab technician has received sequencing files for a mix of samples. Some came with two read files and others with only one, and she has to list them all in a form that the pipeline will accept.

For nf-core/rnaseq 3.22.2, that list is a samplesheet, a CSV file with four columns. The reference page in the nextflow-development skill of Anthropic's Bio-Research plugin shows this layout:

```csv
sample,fastq_1,fastq_2,strandedness
CONTROL_REP1,/path/to/ctrl1_R1.fq.gz,/path/to/ctrl1_R2.fq.gz,auto
```

Three columns are required. The `sample` name must be alphanumeric, with underscores allowed. The `fastq_1` column holds the absolute path to the R1 file. The `strandedness` column is the third required one, filled with `auto` in the example. Only `fastq_2`, the absolute path to the R2 file, is optional. For her samples with a single read file, which are single-end data, she leaves `fastq_2` empty.